# Timing a report generator against the prompt cache clock

Consider a service that sends a large reference manual to `claude-opus-5-6` through the Claude Messages API, caches it with prompt caching, and asks for long written reports. Suppose one report takes three and a half minutes to generate.

| Time | Event |
|---|---|
| 09:00:00 | Request A starts and writes the manual to the cache. The lifetime (TTL) begins here. |
| 09:03:30 | Response A finishes. |
| 09:05:00 | The default 5-minute minimum lifetime runs out. |

Because the clock is tied to the start of the request and keeps running during generation, the user has 90 seconds, not five minutes, to send a follow-up that is inside the lifetime. A request B that starts at 09:04:30 reads the entry, and that use refreshes the lifetime, again measured from B's own start. A request B that starts at 09:07:00 falls outside the window.

Two usage fields in the API response show which case occurred. A large `cache_read_input_tokens` means the manual was retrieved from the cache. A large `cache_creation_input_tokens` means it was written again at the breakpoint, the block marked with `cache_control`.

When long responses routinely push the next request past the lifetime, the 1-hour cache TTL is the option to choose. The trade is in the write price:

- A 5-minute write costs 25 percent more than base input tokens.
- A 1-hour write costs 2x base input tokens.
- A read costs a fraction of the base input token price, using a multiplier that depends on the model.
- Uncached content is billed as regular input tokens.